If a request to the Claude API beta gives a region code that the control will not take from the requesting organization, it gets back a response with status 400. The accompanying message names the field. In the beta reference this error goes by the code `region_not_supported`, and the type of its `details` is `BetaRegionNotSupportedErrorDetails`.